An application often wants the results of an agent's work, such as a script it wrote, on local disk. With Claude Managed Agents (beta) and the C# SDK, it gets them by listing files scoped to the session (`client.Beta.Files.List` with `ScopeID` plus the `managed-agents-2026-04-01` value in `Betas`) and then downloading them by ID through `client.Files.Download`. The files saved this way are the ones that the agent wrote to `/mnt/session/outputs/`.